**Restart commands for `cma-server` and `sandbox`**

`cma-server` and `sandbox` are the Docker Compose services that you restart so that a `files.store` setting, which names the storage for the preview Files API, takes effect on self-hosted Claude Managed Agents. The order is fixed:

```bash
docker compose stop sandbox
docker compose up -d --force-recreate cma-server sandbox
```

These commands are one part of a longer routine: stop clients, wait for idle sandboxes, restart, check the logs. Each later edit to `files.store` calls for the full routine again.